The plugin-dev agent-development skill recommends a four-step test of triggering, meaning whether Claude invokes a Claude Code plugin agent in the right situations. First, write the agent with specific triggering examples. Second, use phrasing similar to those examples in the test. Third, check that Claude loads the agent. Fourth, verify that the agent provides the expected functionality.